# Where skills in the Claude apps come from

In claude.ai and the Claude desktop app, a skill is a directory with a `SKILL.md` file that defines when the skill should be activated and what instructions Claude should follow. Skills are available on Free, Pro, Max, Ultra, Team, and Enterprise plans, and they run in Claude's code sandbox, so **Code execution and file creation** must be on. The skills a person can use come from several sources: Anthropic, Anthropic's partners, the person's organization, and the person's own work.

**Anthropic skills** are pre-built. They create Excel, Word, PowerPoint, and PDF documents, and they activate automatically when they are relevant to the request.

**Partner skills** are supplied by Anthropic's partners. They are built to work with those partners' MCP connectors, which are connections that let Claude reach external services and data.

**Organization-provisioned skills** belong to Team and Enterprise plans. An Owner on one of those plans deploys them across the whole organization.

**Custom skills** are the ones you create yourself for a specialized workflow. Generating emails, applying brand guidelines, and integrating with your issue tracker are typical uses.

A marketing analyst on a Team plan could meet all four kinds in a single week. An Anthropic skill could build her PowerPoint deck, a partner skill could work alongside that partner's connector, a skill that an Owner deployed could cover a company-wide procedure, and a custom skill of her own could draft her emails.